Successful Claude requests aren't proof that Anthropic can currently reach your encryption key. After contact is lost, requests that store data under the key might go through for up to 1 hour. They then fail until the key is reachable again. This is how customer-managed encryption keys (CMEK) behave when the key is out of reach, and an outage of your key management service (KMS) is one possible cause among others.